**Getting requested information back to Claude**

A user asks an application built on the Claude API what time it is, and Claude responds by requesting a call to a time function. The request alone produces no answer. Two jobs remain for the developer: executing the function in the application's code, and sending its output to Claude. Only after that does Claude have the information it asked for. This execute-and-return step is the part that completes the tool use workflow.